**Q: How do I get a logo and a support link onto my plugin's listing in Anthropic's directory?**

Add them to the Claude Code plugin's manifest, `.claude-plugin/plugin.json`. When you submit the plugin, Anthropic's directory reads five fields for the listing: `icon`, `documentationUrl`, `supportUrl`, `privacyPolicyUrl`, and `termsOfServiceUrl`.

`icon` is the path of an image file inside the plugin, not a web address. The other four are each an `https://` URL.

```json
{
  "name": "deploy-tools",
  "icon": "./logo.png",
  "documentationUrl": "https://example.com/docs/deploy-tools",
  "supportUrl": "https://example.com/support"
}
```

These fields serve the directory listing only, and Claude Code ignores all five when it loads the plugin. Before Claude Code v2.1.281, `claude plugin validate` prints an `Unknown field` warning for each of them, which fails a `--strict` run.